In payments, authentication and similar logic, the order in which events happen matters. For such logic, one Claude marketplace plugin is listed as running formal verification that hunts for the sequence breaking a rule the user has set. A bug blocks only when it has been reproduced on the real code. These claims come from the listing for Verity by Codacy, a pair programmer for coding agents.